**Q: A teammate told me the slack-gif-creator skill bans `width=1` lines. True?**

Your teammate is right. Anthropic's slack-gif-creator skill, part of the anthropics/skills repository, instructs Claude to always set `width=2` or higher for outlines and lines when drawing GIF frames with PIL. Its reason is visual: it says thin lines (`width=1`) look choppy and amateurish. The skill's own drawing examples go thicker than the minimum:

```python
draw.rectangle([x1, y1, x2, y2], fill=(r, g, b), outline=(r, g, b), width=3)
draw.line([(x1, y1), (x2, y2)], fill=(r, g, b), width=5)
```

The rule belongs to the skill's broader guidance on quality, which ends: "A good Slack GIF should look polished, not like placeholder graphics."